To run server certificate renewal on a fixed schedule, make each run a no-op while over 30 days of validity remain. Claude Platform MCP tunnels (research preview) support this in Docker Compose deployments with programmatic access, where the setup component's `renew-cert` command handles renewal. Thirty days equal 720 hours, so the flag to append is `--renew-before=720h`:

```bash
docker compose run --rm setup renew-cert --output=dir:/data --renew-before=720h
```